**Clearing and an attestation still in effect**

Clearing, on the Security posture page in claude.ai, does more than irreversibly delete an attestation's comment. If the attestation is still in effect, the clear ends it. The control may then stay without an attestation, because the page does not always offer a way to attest on that control again after a clear.